Why does a request to permanently delete an object version under `slab/` fail, whoever sends it, on a customer-held Amazon S3 bucket built from Anthropic's Enterprise Frontier Safeguards (EFS) CloudFormation template? The bucket policy denies `s3:DeleteObjectVersion` to principal `"*"` under both `slab/*` and `safeguards-data/slab/*`. Versions in those folders still go away through the lifecycle rules, which the denial does not stop. The statement responsible is `NobodyHardDeletesSlabVersions`, and a customer who wants to empty the bucket has to remove it first.